A script that keeps its Claude Managed Agents headers in one shared array sets that array aside when it uploads a file. The shared set contains `Content-Type: application/json` and `anthropic-beta: managed-agents-2026-04-01`, and the upload is a form request that sends neither one. Pass just the API key and `anthropic-version: 2026-10-21`, attach the local path to the `file` field with cURL's `-F` flag, and send it to `POST https://api.anthropic.com/v1/files`.

```bash
curl -X POST https://api.anthropic.com/v1/files \
  -H "x-api-key: $ANTHROPIC_API_KEY" \
  -H "anthropic-version: 2026-10-21" \
  -F "file=@data/notes.txt"
```